**When subscription plans determine Claude Code features**

Availability by subscription plan is the rule that the plan (Pro, Max, Ultra, Team, or Enterprise) decides which plan-dependent Claude Code features a person gets. It applies only when the person signs in with a claude.ai account. It does not apply to authentication through a cloud provider, such as Amazon Bedrock or Microsoft Foundry, or through an Anthropic Console API key. In Enterprise organizations with the HIPAA configuration applied, some of the plan features are turned off.